Step 1 of the written-consent skill in Anthropic's claude-for-legal corporate-legal plugin is called "Identify the action". Claude is told to ask what action the board needs to approve and to gather five things: a one-sentence description of what is being approved, supporting detail, the effective date (today or a specific date), the signatories (the full board or a specific committee), and any director conflict. Supporting detail might be the name of the officer being appointed, the amount and price of an equity grant, or the counterparty and value of a contract.